"We froze the agent on Monday, so I assumed everything it ever produced would stay put." The developer saying this maintains a translation pipeline for a game studio on a self-hosted Claude Managed Agents server. She wants subtitle drafts from a session that a colleague archived, and she planned to fetch them later in the week.

That plan is unsafe. A pause interrupts an agent's running sessions and refuses new work, but it gives no protection to the `/workspace` volumes of three kinds of session: terminated, archived, and deleted. Those sessions can lose their volumes at any time, whether or not the agent is paused.

She should copy the drafts now if the volume still exists, for example by mounting it read-only. For sessions that haven't been archived yet, the safe order is to copy the files first and archive afterward, because archiving can't be undone.